An animation studio's agent has to run rendering jobs on the studio's own graphics workstations and remember each director's preferences between sessions. The team uses Claude Models on Google Cloud (Anthropic managed) and estimates an afternoon's work.

Self-hosted sandboxes, in beta on this platform, fit the first requirement, but three restrictions change the estimate:

1. **The worker is hand-written.** `ant beta:worker` and the SDK worker helpers aren't supported, so the studio writes its own worker program against the Environments Work endpoints.
2. **Authentication differs.** The worker signs in with Google Cloud credentials, not an environment key.
3. **Memory stores are unavailable.** Sessions in these sandboxes can't use them.

The third restriction affects the directors' preferences directly: the design can't keep them in a memory store, so the studio has to handle them another way.